**Which data residency fields an Update Workspace request lists**

Two data residency settings are listed as request parameters when a Workspace is updated through the Claude API (`POST /v1/organizations/workspaces/{workspace_id}`): `allowed_inference_geos` and `default_inference_geo`. The sample 200 reply returns one field more than that. Alongside `"unrestricted"` for the allowed geos and `"global"` for the default geo, it includes the value `"us"` under `workspace_geo`. All three are nested inside the `data_residency` object of the returned Workspace, and `workspace_geo` is the one with no counterpart among the request's listed parameters.